**If our admin disables web fetch in the Claude Console, won't the Messages API just ignore the tool? I'd rather not touch my request code.**

No, you will have to change the requests. As of October 20, 2026, an organization admin could turn web fetch off for the whole organization on the **Capabilities** page of the Claude Console (platform.claude.com/settings/capabilities). With the setting off, a Messages API request that includes the web fetch tool fails with a 400 error. The API rejects the request because the tool is in it, and it does not carry on without the tool. Before the admin flips the setting, find every Messages API call that includes web fetch and remove the tool from it.